**Claude for M365 and device rebuilds**

Claude for M365 data is lost when a device is rebuilt, reimaged, has its profile wiped, or is handed to someone else, unless it is exported first. The loss covers chat history, uploaded skills, connector registrations, and sign-in credentials. The add-in keeps all of these in browser storage on the device itself, and Anthropic does not back them up, so the export has to come before the change.